# Worked example: from a 401 to the consent screen

A shop runs an MCP server at `https://example.com/mcp`, modeled on the example TypeScript Express server for lazy authentication in Claude connectors. Lazy authentication postpones OAuth until a protected tool is called. Here a user asks for past orders, Claude calls `get_my_orders`, and the server returns `401`.

**Protected resource metadata.** The server publishes this RFC 9728 document twice: at `/.well-known/oauth-protected-resource/mcp` and at `/.well-known/oauth-protected-resource`. The suffixed path matters because clients try it first when the MCP URL has a path component, as `/mcp` is.

**Authorization server metadata.** Claude next reads the issuer's RFC 8414 document. In the example it holds `issuer`, `authorization_endpoint` and `token_endpoint`, plus:

```ts
scopes_supported: ["profile", "orders:read"],
response_types_supported: ["code"],
grant_types_supported: ["authorization_code", "refresh_token"],
token_endpoint_auth_methods_supported: ["none"],
code_challenge_methods_supported: ["S256"],
client_id_metadata_document_supported: true,
```

**The `/authorize` request.** The shop never registered Claude, stores no clients, and runs no Dynamic Client Registration endpoint. It relies on a Client ID Metadata Document (CIMD): Claude's `client_id` is an HTTPS URL, and the authorization server fetches that URL to read the registration details.

**Checks before consent.** The server confirms that the `client_id` field inside the document equals the URL it fetched. It then compares the requested `redirect_uri` with the document's `redirect_uris`, requiring an exact match. If the client is Claude Code, the URI is a loopback address carrying an ephemeral port, so the comparison ignores the port. The shop may also insist that non-loopback redirect URIs share the `client_id` URL's origin.